Fully revoking Claude's tools in a Slack channel may take two or more requests. Access can arrive by several routes: an attachment on the channel itself, and another on the workspace, which reaches its public and private channels. Claude holds the access as long as any such route remains, and a session in progress might retain plugins and instructions besides. Each route is a Bundle target, one attachment of a Claude Tag Bundle (a named set of access), and a detach request deletes a single target. The Claude Tag API is in beta and limited to Claude Enterprise organizations.